**Why a pinned Opus model in Claude Code changed to Opus 4.6**

Some Claude Code users found themselves on Opus 4.6 in March 2026 even though they had pinned an older Opus model. The cause was release 2.1.68 (March 4, 2026), which dropped two models from Claude Code on the first-party API and automatically migrated anyone pinned to them. The two dropped models were Opus 4 and Opus 4.1, and the destination in both cases was Opus 4.6.